Thinking with tool use is a supported combination in the Claude API: a single Messages API request can turn on thinking and also define tools. Thinking is the reasoning Claude does apart from its visible answer, returned in `thinking` content blocks, and tools are functions that the developer describes in the `tools` parameter. With both in play, Claude can reason through two parts of the job: selecting which tool to call, and processing the results that a tool returns.